**Where do I find a tool's result and how long it took?**

I'm logging tool calls from a `PostToolUse` hook in the TypeScript Agent SDK and was going to time them by hand.

The hook's input, `PostToolUseHookInput`, has fields for both:

```typescript
type PostToolUseHookInput = BaseHookInput & {
  hook_event_name: "PostToolUse";
  tool_name: string;
  tool_input: unknown;
  tool_response: unknown;
  tool_use_id: string;
  duration_ms?: number;
  mcp_server?: McpServerProvenance;
};
```

Read the result from `tool_response`, which is typed `unknown`, as `tool_input` is. The timing is in `duration_ms`, an optional number, so your logger has to cope when it's missing. `tool_name` and `tool_use_id` identify the call. `mcp_server` is set for tools that come from an MCP server and requires Agent SDK v0.3.274 or later.